Memory for AI agents that is tied to a sign-in and grounded in the physical world is what one plugin in the Claude marketplace says it offers. That plugin is called Emem, and the characterisation comes from its own marketplace listing. Anyone looking for the entry can find it on claude.com under the path /marketplace/plugins/emem.